Chatbase lets companies customize the personality and tone of the AI agent they deploy for customer support. Founder Yasser Elsaid highlighted this option in Anthropic's case study on how Chatbase uses Claude, saying, "A few people use their AI agent as their brand mascot to communicate with customers."